Older Python code that builds prompts from the `HUMAN_PROMPT` and `AI_PROMPT` exports cannot run on v1 of the Anthropic Python SDK. Both names are gone, and so is the completions method they were used with, because v1 dropped the legacy Text Completions API. No substitute constants exist. During an upgrade from `0.x`, rewrite each `client.completions.create()` call to use the messages method, `client.messages.create()`.

```python
from anthropic import Anthropic

client = Anthropic()
client.messages.create(...)
```